**Putting a member back on the inherited limit**

After a project ends, an admin may want a Claude Enterprise member to lose their individual cap and follow the defaults again. The limit that then applies is whichever one the member inherits from their group, their seat tier or the organization. When no default exists at any level, nothing takes over, and the member can spend without a limit. The Spend Limits API operation that produces this fallback is removal of the member's per-user override with `DELETE /v1/organizations/spend_limits/{spend_limit_id}`.